The founder of a small investment firm has decided to bring Claude into daily work and does not know what to do first or in what order. Anthropic's guide "The AI investment firm" gives five steps. Pick one process, choosing one the team already measures. Record the baseline: how long the work takes today and how often it is right. Build the eval, a test set drawn from the team's real work, and write the skill, in which the people who do the work best set down how they do it. Connect the systems the process touches and name the owners of the skill, the eval and the results. Move up a stage when the evals say so. After that, the guide says to pick the next process.